**How many memory stores can a self-hosted Managed Agents session attach, and how?**

Eight memory stores is the most that a single session in Claude Managed Agents (beta, Claude API) will accept. Running the session on a self-hosted environment does not change how stores get attached: the procedure matches the one for cloud environments. At session creation, list each store you want in the field named `resources`. Developers working in C# or Go will see the same field capitalized as `Resources`.